**A missing `usage_report` with an OAuth token in the TypeScript Agent SDK**

When a `/usage` prompt returns text but no structured `usage_report`, even on Agent SDK v0.3.273 or later, the credential's scope is one possible cause. Among the field's requirements is a claude.ai credential that shows a known plan type or carries the `user:profile` scope. One kind of token has only `user:inference` and so doesn't qualify by default: the token created by `claude setup-token` and supplied through `CLAUDE_CODE_OAUTH_TOKEN`.